**How can I tell that adding a Workspace member succeeded? What does a good response look like?**

A successful call to the Claude API's beta Create Workspace Member endpoint returns HTTP 200 with a JSON object describing the membership. For example:

```json
{
  "type": "workspace_member",
  "user_id": "user_01WxYzAbCdEfGhJkMnPqRsTu",
  "workspace_id": "wrkspc_01AbCdEfGhJkLmNpQrStUvWx",
  "workspace_role": "workspace_admin"
}
```

This sample shows a user who was added with the `workspace_admin` role. The `type` field is always `"workspace_member"` for this kind of object. In the example, the user ID starts with `user_` and the Workspace ID starts with `wrkspc_`, which makes the two easy to tell apart when you read the output.